At an accounting firm, a few associates use AI far more than anyone else, and colleagues keep bringing them questions. The training coordinator has only an introductory class to offer and wonders what these people should be taught next.

Anthropic's Enterprise AI Transformation Guide has a name for this group: power users, an organization's AI champions. In Step 3, "Scale impact," the guide says they deserve deep technical training, and it lists three subjects: advanced features, prompt engineering nuances, and sophisticated troubleshooting.

The recommendation follows from the guide's view that different audiences need very different learning journeys. Executives, for example, don't need to master prompt engineering, while power users should learn its finer points. The coordinator can build a separate advanced track for these associates around the three subjects.